**Why a syntax score is either 10 or 0**

In a prompt evaluation of Claude's generated code, a syntax score takes one of only two values. A 10, the perfect score, means the output parsed successfully. A 0 means the parser raised an error. No partial credit lies between them. These scores come from code-based grading, which relies on three separate validation functions: one for JSON, one for Python, and one for regular expressions.